**An Admin API key reaches private projects, so it reaches every project, right?**

*I've read that the key can set project tags even on private claude.ai projects. I assumed nothing was off limits.*

The first part is true: an Admin API key reads and sets project tags (labels such as `team` set to `research`) on private projects. It doesn't follow that every project is reachable. If a claude.ai project is protected with trusted devices, the project tag endpoints answer with a `404` error, so you can neither read nor set its tags through them. This Python SDK call fails that way when the ID names such a project:

```python
client = anthropic.Anthropic()

project_tags = client.beta.organization.apps.projects.tags.retrieve(
    "claude_proj_01KGp4eZNug9ri4kE35RSppq"
)
```

These endpoints are in beta for eligible Claude Enterprise organizations, and other kinds of project return `404` too.